`cold-call-prep`, a skill in the Law Student plugin of Anthropic's claude-for-legal repository, lists "Be the professor" among the things it does not do. What it offers is a prediction of question patterns for an assigned case. The skill warns that the actual cold-call, the professor's questioning in class, can go anywhere, and adds that "professors surprise."